**Subscriptions to events from MCP servers in Claude Code**

Subscriptions to events from MCP servers were changed in Claude Code 2.1.352 so that they no longer end after 30 minutes. The change applies to three kinds of session: Remote Control, VS Code and Claude Desktop. Before this release, a subscription in those sessions came to an end at the 30-minute mark.